`meeting-prep` belongs to the Humantic AI plugin for Claude, where it is one of seven sales skills. It prepares a seller for a specific sales meeting, organizing the preparation around the one outcome that meeting has to produce. The skill covers who is in the room, how each person takes information, what changed at the account, and the ask.